The `version` command of `axt-verify` reports the release installed on your machine:

```bash
axt-verify version
```

`axt-verify` is Anthropic's open-source verifier for the Access Transparency transparency log, which is in beta. Compare the printed release with those that rebuild the latest leaf version (log entry format); for `0x02`, that means `v0.2.0` and later. Upgrade if yours is not among them. When no release that rebuilds the latest leaf version has been published yet, upgrade as soon as one appears. A fresh installation gets the newest release.